A data-analytics vendor reaches Claude through several clouds, depending on the client. Its engineer has one checklist for storing clients' safety data in a vendor-held bucket and wants to reuse it everywhere.

Setup for offering Enterprise Frontier Safeguards (EFS) to customers, a beta capability, depends on the platform:

- **Claude Platform:** the main setup steps.
- **Amazon Bedrock:** its own steps, "Offer Enterprise Frontier Safeguards on Amazon Bedrock."
- **Claude Models on Google Cloud (Google managed):** its own Google Cloud setup steps for platforms.
- **Claude Models on Google Cloud (Anthropic managed) and Claude Platform on AWS:** the "Setup on other platforms" steps.
- **Any other platform where EFS can be offered:** contact the cloud provider's account team.

The two Google Cloud options follow different steps, so the engineer should confirm which one each deployment uses.